**Could someone post a working Python request for the weather tool on Sonnet 5.6? My Sonnet 5 version names the tool in `tool_choice` and now errors.**

Claude Sonnet 5.6 rejects `tool_choice={"type": "tool", "name": "get_weather"}`. Switch to `auto`, make the tool strict, and name it in the user message:

```python
client.messages.create(
    model="claude-sonnet-5-6",
    max_tokens=1024,
    tools=[{**tool, "strict": True} for tool in tools],
    tool_choice={"type": "auto"},
    messages=[
        {
            "role": "user",
            "content": "What's the weather in Paris? Use the get_weather tool.",
        }
    ],
)
```

In a real request, also set an effort level through `output_config` and leave room in `max_tokens` for thinking. Otherwise the response can stop before it reaches the tool call. Apply `strict` only to tools that need it, and handle replies that skip the tool.